# Diagnostic guide: is Claude Code really using Claude Models on Google Cloud (Anthropic managed)?

After configuring Claude Code to call Claude through a Google Cloud project on the Anthropic managed service, start it and run `/status`. What you see decides the next move.

**The `API provider` line contains `on Google Cloud`.** Compare the `GCP project` and `Workspace ID` lines with the IDs you saved, then send a short prompt such as `Hello, Claude`. Getting a reply confirms working credentials and a working IAM role.

**A login prompt appears, another provider is listed, or the `API provider` line is missing.** Work through three checks:

1. `CLAUDE_CODE_USE_ANTHROPIC_GOOGLE_CLOUD` has the value `1`.
2. `claude --version` prints 2.1.307 or later. An older version calls for `claude update`.
3. None of `CLAUDE_CODE_USE_BEDROCK`, `CLAUDE_CODE_USE_FOUNDRY` and `CLAUDE_CODE_USE_ANTHROPIC_AWS` is set. Remove them from the shell and from your settings files.

`CLAUDE_CODE_USE_VERTEX`, the switch for the separate Google managed service, is allowed to stay set. Restart Claude Code whenever you change a variable, then run `/status` once more.

**A reply arrives, but `GOOGLE_APPLICATION_CREDENTIALS` is set in the terminal.** The reply doesn't show that your own sign-in was used. In this state Claude Code takes its credentials from the file that the variable names and disregards your Application Default Credentials sign-in, the one made with `gcloud auth application-default login`. Exit Claude Code, clear the variable in the same terminal, and relaunch:

```bash
unset GOOGLE_APPLICATION_CREDENTIALS
claude
```